**Hook, MCP server and CLI components**

Hook, MCP server and CLI are component types found in Claude Enterprise plugins, the packages that extend Claude for an organization's members and are managed with the Plugins API.

- A **hook** is an action that runs automatically when an event occurs in a session. One such moment is just before Claude uses a tool.
- An **MCP server** connects Claude to tools and data in another system, using the Model Context Protocol.
- A **CLI** is a command-line program that the plugin lets Claude run.